Before writing or changing a node of the specification in a project that uses SpecSheriff, the plugin's Claude marketplace listing says to load the skill holding the project's guidelines. Those guidelines describe how the specification is kept and how it is implemented. Editing a node is among several situations that call for them. The skill that carries these guidelines in the SpecSheriff plugin is named spec.